Someone who wants to monitor Claude Code, Cowork, or the Agent SDK should not rely on the guide to OpenTelemetry tracing for the Claude API and the Anthropic SDK, since each of these products is documented on its own. For the Agent SDK, the place to look is Agent SDK observability. Cowork is handled under Cowork activity monitoring with OpenTelemetry, and Claude Code under Claude Code monitoring.